# The anatomy of a Safety Case response

Every Safety Case that Anthropic sends names flagged messages for an organization to investigate. The response is the organization's report of what it found. Through the Safety Cases API, a beta part of the Compliance API, that report is one request, due within 7 calendar days of the case's `created_at` timestamp. It is also final: responding closes the Safety Case, and the response can't be changed later.

In the Python SDK, the request is a call to `respond` on a client created with the admin key:

```python
import os

import anthropic

client = anthropic.Anthropic(api_key=os.environ["ANTHROPIC_ADMIN_KEY"])

case = client.beta.compliance.review.cases.respond(
    "rvc_01Hq3Zt8KpWv5NcR2yLbXs7D",
    determination="violation",
    policy_categories=["cyber"],
)

print(case.status.type)
```

The first argument is the ID of the Safety Case. The last line prints the status of the case that the call returns. The content of the report travels in three fields, each with its own rule about when to include it.

**`determination`** is always required. It judges the Safety Case as a whole and takes one of two values, `violation` or `no_violation`.

**`policy_categories`** is conditionally required. A `violation` needs it, which is why the call above names `cyber`.

**`verdicts`** is optional, and the call above omits it. It works at a finer level than `determination`, for a team that wants to judge messages one by one. The value is a list, and each entry carries three things:

- `item_id`, which identifies the message
- `determination`, the finding for that message
- `policy_category`, either a category or `null`

An entry whose finding is `no_violation` always has `null` as its `policy_category`.